The Message Batches API on the Claude Platform runs Messages API requests asynchronously, so a submitted batch takes time to finish. Most batches complete within 1 hour. The maximum is 24 hours, which is the upper bound an application should allow for between creating a batch and having all of it processed.